**Q: Our agent installs a dependency or two mid-run. What's the tightest way to permit that?**

List only the registry hosts it needs in `allowed_hosts`, and leave `allow_package_managers` (Java, PHP: `allowPackageManagers`; C#, Go: `AllowPackageManagers`) at `false`.

In a `limited` cloud environment of Claude Managed Agents (beta), that flag is broader than its name suggests. It opens the package manager hosts to sandbox code, and they include every repository and path on `github.com`, `gitlab.com` and `bitbucket.org`. Anyone can publish content on those sites, and code in the sandbox can upload files to them.

One case forces the flag on: when the environment's `packages` setting (C#, Go: `Packages`) lists packages, `allow_package_managers` must be `true`.